**Plugins & skills compared with Claude Code managed settings**

Organization settings > Plugins & skills controls plugins for members of a Claude Team or Enterprise organization in claude.ai and Cowork. Plugin policy for the Claude Code command line is set in a different place, Claude Code managed settings. If one plugin has to reach both the members in claude.ai and Cowork and the developers in the Claude Code command line, the organization can decide between the two or use them together.